**Worked example: a designer, a developer and an admin using Claude Design**

On June 17, 2026, Anthropic's claude.com changelog announced a beta update under the title "Claude Design now follows your design system". It described a product that keeps to a user's components across projects, edits on the canvas, and hands off to Claude Code. The example below follows three people on a larger team to show which part of the update each one would use.

**The admin.** Larger teams gained a new admin role in this update. The person who holds it approves a single standard design system for the team. That admin can also lock down edits.

**The designer.** She opens the Claude desktop app and finds Claude Design in the sidebar, the new home it received with the update. She works on a screen, making her changes on the canvas, and Claude Design keeps to her components as she moves from one project to another. When the design is finished, she hands it to Claude Code.

**The developer.** He is in a Claude Code session when he needs design work, so he starts from that session by entering:

```
/design
```

Between them, the designer and the developer use both routes that connect design and code. One route hands a finished design from Claude Design to Claude Code, and the other begins in a Claude Code session with `/design`.